Scripts that save many plugin archives should label each file with the plugin ID and version ID they requested, not with the name the server suggests. The suggested attachment filename is derived from the Plugin's name and is not unique, so two downloads can arrive with the same one. This applies to Download Plugin Version Archive, the Claude Enterprise Plugins API call `GET /v1/organizations/plugins/{plugin_id}/versions/{version}/content`, whose response body is the zip archive sent with the content type `application/zip`.